**The "Concise" output style in Claude Code**

"Concise" is a built-in output style that Claude Code added in version 2.1.237, released on August 20, 2026. With this style selected, Claude leads with results and skips preamble and narration. The style was described as changing only the presentation, since Claude does the work just as thoroughly. To select it, open `/config` in Claude Code and choose Concise under Output style.